**`deploy` tutorial client: three conditions it takes as given**

`deploy` is the only custom tool in the Python client that the async tools tutorial for Claude Managed Agents (beta) builds. The client runs that tool in the background and messages the agent while it works. Its design rests on three assumptions:

1. The agent calls `deploy` one time.
2. There is no budget.
3. No other call waits on the client.

A session that breaks any of the three falls outside what the program was written for.